**First time deploying a Claude Enterprise MCP tunnel with Docker Compose. What goes in `.env`?**

Four values: the tunnel's ID, its domain, and the addresses of the two images, each pinned by digest. `PROXY_IMAGE` points to `tunnel-gateway` (the proxy), and `TUNNEL_CLIENT_IMAGE` points to `tunnel-client`. Create the deployment directory and the file together:

```bash
mkdir -p mcp-tunnel/config && cd mcp-tunnel
cat > .env <<'EOF'
TUNNEL_ID=tnl_01...
TUNNEL_DOMAIN=abc123.tunnel.anthropic.com
PROXY_IMAGE=us-docker.pkg.dev/anthropic-public-registry/images/tunnel-gateway@<gateway-digest>
TUNNEL_CLIENT_IMAGE=us-docker.pkg.dev/anthropic-public-registry/images/tunnel-client@<client-digest>
EOF
```

Replace the sample ID and domain with the ones that an Owner copied from the tunnel's page in claude.ai, and replace both digest placeholders with the digests of the release that you verified. Later deployment commands run from this same directory.